**Inside one session, or between sessions?**

The choice of Claude Code feature depends on where the message has to go. If it stays inside one session or one team, subagents and agent teams handle it. If it has to leave for a separate session, such as one running a migration in another terminal or working in a different worktree, it needs a channel between sessions. That channel is cross-session messaging, which requires Claude Code v2.1.224 or later on macOS, Linux and WSL 2, or v2.1.234 or later on native Windows.